Products, processes, and financial controls were the areas where controllers' expertise was being built into further AI agents, with rigorous oversight kept in place throughout. Controllers, in this setting, are finance staff who work out why records disagree when the books close each month. Anthropic's article of December 18, 2026 described this expansion as ongoing at Morgan Stanley, which had already put a break-investigation agent into production.